**Q: I thought the re:Invent 2025 long-horizon agent demo builds infrastructure and backend together in one phase. Is that still how its prompts are laid out?**

No, that was the old layout. In the archived `riv2025-long-horizon-coding-agent-demo` repository, the CDK-first deployment flow (commit `3744400`) split "Phase 2: Infrastructure + Backend" in two:

- **Phase 2a:** the agent writes the CDK code plus stub handlers, then commits and pushes.
- **Phase 2b:** the agent polls the deploy-state stored in AWS SSM until it has succeeded, then implements the full handlers.

Phase 3 follows with an explicit wiring step. The agent reads the API URL from SSM deploy-state and creates `frontend/.env`, setting `VITE_API_URL` so the frontend knows where the deployed API is.